The frontend-design skill in Anthropic's claude-plugins-official repository makes active voice the default for the interface copy that Claude writes. It also sets a standard for the CTA, or call to action: the label says exactly what happens when someone uses it. The example the skill gives is to write "Save changes," not "Submit."